**Two asks from my manager: what did one particular Claude Managed Agents session cost, and which Slack channels drive our spend? Same API for both?**

Both come from the Claude API's `GET /v1/organizations/analytics/cost`. For the first, `session_ids[]` filters to usage incurred by specific Claude Managed Agents sessions, identified by tagged session ID (`sesn_...`); `group_by[]=session_id` gives per-session values. For the second, `group_by[]=slack_channel_id` gives per-channel values, and `slack_channel_ids[]` limits the report to usage originating from the Slack channels you list. Each filter accepts up to 100 items.

As a beta endpoint, it requires `analytics-usage-cost-2026-08-24` in the `anthropic-beta` header. It accepts a `read:analytics`-scoped key or an Admin API key and returns 400 for organizations with HIPAA readiness enabled.